**Message threads: two refusal cases that need the full conversation**

Message threads on the Claude API require the full conversation to be resent in two situations under Resumable Messages (beta):

1. A token retry on another model. The client sends the full conversation in a new create request or without `thread`.
2. A paused response from the server-side fallback model. The thread doesn't store responses from that model, so the client resumes with the response's token and the full conversation.